An empty response from a funding-round lookup can come from asking the question from the wrong side. "What rounds did X raise?" is a company-perspective question and needs the value `company_raising_funds`, whereas "What did investor Y invest in?" is an investor-perspective question and needs `company_investing_in_round_of_funding`. Both are values of the `role` parameter on `get_rounds_of_funding_from_identifiers`. Rule 5 of the funding-digest skill in the S&P Global plugin describes them and cautions that a mismatched role yields nothing, silently.